For a progress update on an async tool call, the Claude Messages API 400 error ``a `tool_result` that holds a `tool_reference` block`` is cleared in up to three steps:

1. Delete the `tool_reference` blocks from the update's `content`. Claude doesn't receive them after that.
2. Delete the result itself if the blocks were all that it held.
3. Skip the request entirely if its `user` message is now empty, and send the call's next result when that result is ready.